**I want to offer free shipping in my Etsy shop. The Product Pricing for Etsy plugin only models that for a single item, correct? A lot of my buyers order three things at once.**

Not correct: it handles both cases. The plugin's `free-shipping-price` skill shows what free shipping does to profit for one item and also for several items in one order, according to its Claude marketplace listing. The skill's other job is to work out the Etsy price when shipping is included in that price. A seller wanting to offer free shipping is one of the situations the skill's description names for its use, so your question falls within its purpose.